What a Safety Case Response says, in Enterprise Frontier Safeguards (beta), is whether your team found a violation in the flagged activity that Anthropic sent for review. Submitting one also confirms that you investigated, that you identified the cause and, where a violation occurred, that you took steps to keep it from happening again. Names, evidence, and Transcripts can stay with you. Any information that you do choose to include becomes part of the Safety Case.